# Planning a large MCP server for Claude Code: tool count and discoverability

An author preparing a Model Context Protocol (MCP) server with many tools usually asks first how many tools Claude Code allows. There is no fixed per-server tool cap. What bounds the number in practice is the user's context window budget. Tool search, the feature that holds tool definitions back until Claude needs them, eases that budget by loading just tool names and server instructions when a session starts.

The harder problem is making a deferred tool findable. Claude issues a query, and tool search matches it against tool descriptions. That matching reads only the portion of each description inside Claude Code's shorter length limit, which is 4,096 characters by default. A deferred tool's description may run to 16,384 characters by default once loaded, yet words beyond the shorter limit play no part in the match.

A checklist for each description:

1. Open with the words Claude would search for.
2. Follow with the critical details.
3. Leave secondary material for the end, and keep the whole text concise.

Users on older Claude Code releases had tighter bounds. The shorter limit was 2,048 characters before v2.1.296. Before v2.1.295, that shorter limit was applied to all tool descriptions, even those loaded through tool search. An author who expects users on those releases can keep search terms and essential details within the first 2,048 characters.